`inferenceGatewayAutoModeServerChecks`, when turned on in Claude Desktop on 3P, adds two things to Auto requests and to Manual requests from the Claude tab: an `anthropic-beta` value and `safeguards`. The `safeguards` data consists of session details such as rules, folder paths and a user name, which the inference provider uses to check risky actions. After Anthropic ends the built-in check that reviews risky actions, other modes can send both items too, for browser actions, wherever Auto mode is allowed.